**Meeting minutes: kickoff of a small-budget Claude API latency search**

*Workload:* a contract-summarizing service on the Claude API, with long inputs and an existing eval. *Aim:* weigh many speed changes against each other on that eval.

**Item 1: which limit binds.** Tomás reported that the dollar budget covers more passes than the afternoon available does. Agreed: the plan states that minutes, not dollars, are binding, and it gets re-priced after every stage from that stage's actual cost.

**Item 2: no final re-run.** The time does not reach the final re-run, the fresh pass that produces reportable numbers. Ines asked whether to mention this only in the write-up. Rejected: the limit is stated now, at the start. The deliverable is a set of directions with rough sizes, each labeled solid or a hint, alongside what it would cost to settle each one.

**Item 3: saving runs.** Wen proposed running candidates without the baseline (the current setup) beside them. Rejected, since the side-by-side baseline is never dropped. Passes will use a smaller slice of tasks instead.

**Item 4: caching.** Input tokens dominate the cost of a run here, so caching makes every later run cheaper and goes first. Method: take one representative request shape and time it cold against cached, repeatedly. If kept, caching becomes part of the baseline.

**Item 5: caching and quality.** The service does not cache today, so this search would be the one turning it on. A timing shows seconds only. The first pass over the eval will therefore include one baseline without caching.

*Actions:* Tomás writes the limitation at the top of the report; Wen runs the cold and cached timings.